# Decision guide: which attribute groups your Agent SDK telemetry?

OpenTelemetry data from the Claude Agent SDK can be grouped in several ways. Pick the key by the question you are asking.

| Question | Use |
| - | - |
| Which agent sent this? | `service.name` |
| Which version or environment? | Custom resource attributes |
| What happened across one session? | `session.id` |
| Which spans go with this log event? | `trace_id` and `span_id` |

**By agent.** The Claude Code CLI that the SDK runs reports `claude-code` as its `service.name` until you change it. Override it when several agents, or other services, export to the same collector.

**By deployment.** Add key-value pairs alongside the name. In Python:

```python
options = ClaudeAgentOptions(
    env={
        # exporter variables also go here
        "OTEL_SERVICE_NAME": "support-triage-agent",
        "OTEL_RESOURCE_ATTRIBUTES": "service.version=1.4.0,deployment.environment=production",
    },
)
```

Both settings land on all of the agent's spans, metrics and events as resource attributes. In TypeScript, use `options.env` and spread `...process.env` first.

**By session.** Spans, which are in beta, include `session.id` by default. Filtering on it lines up multiple `query()` calls on one session as a single timeline. A falsy `OTEL_METRICS_INCLUDE_SESSION_ID` removes the attribute. From Claude Code v2.1.300 onward, the main session's spans still hold the session ID in `gen_ai.conversation.id` in that case.

**By trace.** When `TRACEPARENT` is set for the run, OTLP event log records take a `trace_id` and `span_id` that match your application's trace, which lets the backend join events to spans. Versions earlier than v2.1.212 left both fields off records emitted outside an active span.